# Briefing: How Default Attack Surface Reduction Checks, Measures and Hands Over Its Work

**Subject.** Stage 1 (Default Attack Surface Reduction) of the attack-surface-analysis skill in the Claude Security plugin for Claude Code. The stage finds candidates, code that is reachable by default but unused by default functionality, and writes gates, patches that block that code.

**Independent checking.** Two kinds of claim go to a clean agent for adversarial validation: every proven candidate, and every gate's claim that it changes no default behavior. The clean agent is handed the claim and its coordinates, never Claude's trace or notes. A gate's claim cannot be checked without the gate patch and regression.patch (the regression suite), so the agent receives both, still without Claude's reasoning. When a claim speaks of every gate, all the gate patches go with it. Claude is told to finish regression.patch before sending a gate's claim, and any later change to it is described in the report.

**Measurement.** The stage's rule is "Report numbers, not adjectives". Four measures are given:

- lines of code (LoC) the gates would make unreachable, determined by reading, as an absolute figure and as a share of core LoC, with a record of what counted as "core" because the percentage is meaningless otherwise;
- entry points the gates would close, out of the total;
- each candidate's axis movement, such as pre-authentication to post-authentication, default-reachable to explicit opt-in, first-message to deep-session, or unreachable;
- the regression suite's coverage by functionality, with the statement that it has not been run.

**Disclosure.** Claude is instructed to stop before it publishes or reports anything. The user sends any upstream contact, vulnerability report or public patch. Gate patches are left under the stage's gates/ directory for the user, and Claude's report is the writeup.